Finding the highest-leverage AI opportunities across a private equity portfolio is the stated job of one slash command in Anthropic's Claude for Financial Services repository on GitHub, anthropics/financial-services. That repository groups its skills, slash commands and data connectors into vertical plugins, and the command for this portfolio scan sits in the private-equity one. Its name is `ai-readiness`, and its definition is the file `plugins/vertical-plugins/private-equity/commands/ai-readiness.md`, where the description reads "Scan the portfolio for the highest-leverage AI opportunities".